**Q: How is the ACME Tickets storefront agent supposed to handle tricky asks like refunds or "is it really sold out"?**

The entertainment README in anthropics/commerce-agents describes a good answer to a sample prompt for each. For a refund request on The Duo show, a good answer reads the demo's refunds policy, which refunds only when a show is cancelled or rescheduled. That show is neither, so it offers a transfer or resale listing and refunds nothing itself. For the Synth-Pop Act sold-out question, a good answer searches live inventory, finds every box-office tier at zero, shows the two fan resale pairs at all-in prices with the premium over face, points to the event page for the waitlist, and claims no scarcity the counts do not show.